Testing at a beekeeping-supply shop is done by hand. A developer opens a notebook, types whatever hive questions come to mind into the Claude-powered product advisor, and notes which answers look good. He now wants to improve the advisor over repeated rounds.

Repeated rounds of run, read, change and re-run are what the `/claude-api hillclimb` flow performs, and the flow needs something different from that notebook. A suitable eval script is a program started from the command line that runs the app on a fixed set of prompts and prints a score. Questions that change from session to session do not qualify.

Two details must be known before iterating: the exact command that launches the eval, and the location where it writes its per-case results. If no such script exists, `/claude-api build-eval` comes first.